Never point a backup load at the database that a self-hosted Claude Managed Agents deployment is currently using. The restore begins by stopping clients and any workers the operator started personally. The backup then goes into a database of its own, so that the current one remains undamaged if the load fails. That second database takes the current database's name with `_restored` added at the end.